"I sent the desk-booking function in the request, so why does it look something up first?" The question comes from a developer of a coworking space app on `claude-opus-5-6`, who recently flagged most functions to load later.

This is the normal sequence for Claude Platform's tool search tool, available on Claude 4.5 and later models. When the request starts, Claude's context holds only the search tool and any non-deferred tools. Anything marked `defer_loading: true` is absent from it, even though the full definition was sent in the `tools` array. When Claude needs an additional tool, it runs a search, the API expands the matches into full definitions, and Claude chooses among the discovered tools and calls them.

If desk booking is among the app's 3–5 most frequently used tools, the developer can remove `defer_loading` from it. Tools without that flag load into context immediately.